**Getting a profile-managed Claude Desktop device onto the console's configuration**

To take a device off its managed profile's configuration and onto the Enterprise Admin Console's, the user signs in to the organization on Claude Desktop 2.37337.0 or later. After sign-in, the app either asks **Which organization do you want to work in?**, where the user picks the organization, or asks for a restart, which the user performs. An extra step comes first when the profile defines an inference provider or bootstrap keys. In that case the user opens the account menu, selects **Log out**, and then selects **Or sign in with Claude.ai**.